**How to prepare Claude Cowork for writing an RFC**

Complete these steps before asking Claude Cowork to draft a design doc (RFC).

**1. Add one connector per tool.** A connector links Claude to one of your systems, and Claude needs one for every tool you want it to use. You decide the permissions and access.

- *Confluence.* Connect the Atlassian Rovo connector, which covers both Jira and Confluence. Claude can then find earlier RFCs and architecture pages and write the new document directly into your engineering space.
- *GitHub.* Claude reads the relevant code and past architecture decision records (ADRs), so the proposal refers to the system as it really is.
- *Notion (optional).* Claude pulls the RFC template from Notion and publishes the draft into your design-review database.

**2. Collect your files in one folder.** Drag in the RFC template, the one-pager or notes you have already written, related past RFCs and the service's architecture diagram. A folder for an event-streaming proposal could look like this:

```
RFCs / 0087-streaming-events
  rfc-template.md
  notes-streaming-migration.md
  current-pipeline-diagram.png
```

**3. Point Claude at the folder.** It becomes the working folder. Claude reads its inputs there and saves three outputs back to it: the draft, the alternatives table and the diagram.

**4. Create a project from your RFCs folder.** The project keeps your template, your review checklist and your team's writing conventions attached.